A `null` base URL is no longer possible on a request object in the Claude Java SDK release for Claude API version `2026-10-21`. When setting it, you cannot hand the builder `null` through `baseUrl(String)`, and the overload `baseUrl(Optional<String>)` has been taken out. When reading it, you still get a `String` from `baseUrl()` on `HttpRequest`, now always non-null.

```java
HttpRequest request = HttpRequest.builder()
    .method(HttpMethod.GET)
    .baseUrl("https://api.anthropic.com") // a non-null String
    .build();
```